A weather alert company is moving its backend to a different cloud. Its assistant relies on Claude writing a script that polls many station readings through a custom tool, and the team needs to know where that capability is offered before picking a destination.

The capability is programmatic tool calling: Claude calls the developer's tools from code inside a code execution container. It has stable status on four platforms:

- Claude API
- Claude Platform on AWS
- Claude Models on Google Cloud (Anthropic managed)
- Microsoft Foundry (hosted on Anthropic)

The qualifiers in parentheses are part of the listing: the Google Cloud entry is the Anthropic managed offering, and the Foundry entry is the one hosted on Anthropic. The feature also requires the code execution tool at version `code_execution_20260120` or later and a supported model, for example `claude-opus-5-6`.